# Office hours transcript: an admin plans a token block for Amazon Bedrock

*An administrator whose teams call Claude in Amazon Bedrock talks with a platform engineer. Bearer tokens, also called Amazon Bedrock API keys, replace AWS request signing.*

**Admin:** We call Claude only through `bedrock-mantle`. Is one Deny on long-term tokens enough?

**Engineer:** No. The same token also works on `bedrock-runtime`. Write two statements. Pair `bedrock-mantle:CallWithBearerToken` with the key `bedrock-mantle:bearerTokenType`, then pair `bedrock:CallWithBearerToken` with `bedrock:bearerTokenType`. Give both a `Resource` of `*` and a `StringEquals` match on `LONG_TERM`.

**Admin:** I found three IAM users holding these tokens. I could attach it to those three.

**Engineer:** That blocks their tokens and nobody else's. The Bedrock console makes a fresh IAM user whenever it generates a long-term token, so next month's token would belong to a user without your policy.

**Admin:** What covers future users?

**Engineer:** If the account is a member account in AWS Organizations, attach the policy as a service control policy. An SCP applies to every IAM user in that account, new ones included.

**Admin:** And then nobody can create these tokens?

**Engineer:** They still can. This policy denies using them, and controlling generation takes different policies.

**Admin:** Our services already have `AWS_ACCESS_KEY_ID`, `AWS_SECRET_ACCESS_KEY` and `AWS_SESSION_TOKEN` set. Do they need a change?

**Engineer:** Check for `AWS_BEARER_TOKEN_BEDROCK`. The Anthropic SDK clients prefer that variable over the AWS credential chain, so a service with both picks the token. Remove the variable, or pass credentials when creating the client, since those outrank everything in the environment.